# Worked Example: From Inbox Triage to Board Meeting Brief in Claude

A manager connects Outlook to the Claude app through the Microsoft 365 connector and asks for a plan for October 21-25. Claude reads calendar and inbox at the same time and returns a structured overview of what needs attention and when time is free. Reading both together exposes a link: the board presentation is Wednesday at 9 AM, while the 47-slide deck sent Friday evening is still unreviewed.

**Triage.** Claude finds 15 emails requiring action and ranks them. The urgent tier includes Sarah Chen's budget data request, which is blocking the Q4 forecast, a Legal signature due Tuesday, and an IT access request. High-priority items belong to this week, and eight medium-priority threads can be batched on Thursday. Claude notes that three threads become urgent by Wednesday unless handled Monday. It can flag weekend emails too.

**Replies.** The manager names each email and the goal of each answer:

```
Reply to Legal (confirm vendor agreement will be signed and returned
by Tuesday 3 PM).
```

Claude drafts the reply from the thread and relevant documents, and the manager copies the draft into the inbox.

**Prep.** For the board meeting, the manager asks Claude to search emails and documents for budget discussions, Q3 performance data and board questions sent ahead. Claude can draw background from email threads, SharePoint documents and OneDrive files into a one-page brief covering the decisions the board expects, questions raised in advance, key numbers needed and topics requiring more input.